**Which Toffu tools only read? And can api_request be used to push a change?**

No, api_request cannot push a change. In Toffu, the marketing plugin on the Claude marketplace, api_request performs reads only, and writes sent through it are refused. The plugin's listing gives this set of read-only tools:

- get_account_context
- query_campaign_performance
- list_entities
- list_campaigns, list_ad_sets and list_ads
- api_request
- creative_report
- account_health
- get_task_result

Changes to an ad account take a separate path. A propose_* tool such as propose_change or propose_write stores the change and returns a preview, and apply_change or apply_write then runs the stored proposal.